Code that waits for every kind of event, or that crashes on an event it has never seen, is fragile when Anthropic is calling for verdicts. An organization may be sent only a subset of the prompt, tool call, and file frames, and an unrecognized event name calls for graceful handling. The place to look is `type`, the top-level body field that holds `"prompt"`, `"tool_call"`, or `"file"` in Inference hooks requests to an AI security server. The feature is exclusive to Claude Enterprise.